**API trigger**

An API trigger gives a Claude Code cloud scheduled task (research preview) its own HTTP endpoint. A POST carrying the task's token in the `Authorization: Bearer` header starts a new session and returns a session URL. It suits alerting systems, deploy pipelines, internal tools and anything else able to make an authenticated HTTP request. The task ID and token below are placeholders for your own URL and token:

```bash
curl -X POST https://api.anthropic.com/v1/claude_code/routines/trig_01ABCDEFGHJKLMNOPQRSTUVW/fire \
  -H "Authorization: Bearer sk-ant-oat01-xxxxx" \
  -H "anthropic-beta: experimental-cc-routine-2026-04-01" \
  -H "anthropic-version: 2023-06-01" \
  -H "Content-Type: application/json" \
  -d '{"text": "Sentry alert SEN-4521 fired in prod. Stack trace attached."}'
```